`effort` should be set explicitly when migrating from Claude Opus 5.5 to Claude Fable 5.2. The parameter governs how deeply the model thinks, and omitting it yields `medium` on Claude Opus 5.5 but `high` on Claude Fable 5.2, one level up. After setting it, repeat the effort sweep on your own evals and take new baselines for cost and latency. Also review the system prompts, skills and other instructions inherited from the earlier model.